The address mcp.cobrief.com is where the connector named Cobrief connects. That connector comes as part of a plugin in the Claude marketplace on claude.com, one meant for searching European procurement data and managing a tender pipeline. Both the plugin and the connector inside it go by the name Cobrief.